**Getting audit results sorted for triage**

Missing legal copy and a hex value that is a few points off may not matter equally to a brand team. To see legal violations ranked high and near-miss colors ranked lower, write the distinction down in the prompt or the project instructions: which rules are mandatory and which are tolerable. Given that guidance during an asset audit in Claude Cowork, Claude Opus 5.5 returns findings in the order you would triage them.